A podcast-research tool has a helper function that shortens old transcript search results before each request. After the team moved to Claude Opus 5.5, some requests started failing with a 400 error.

Claude Opus 5.5 is a model with preserved thinking, as are Claude Haiku 5.5, Claude Sonnet 5.5 and Claude Fable 5.2. On these models, when an application edits an earlier turn, such as a tool result, the thinking blocks that already follow it become invalid. The request can then get a 400 error. The helper makes exactly that kind of edit, so it should not be used on these models.

Server-side compaction is the replacement. It stops a long loop from carrying its whole history forward, and, like server-side context editing, it doesn't count as rewriting a tool result. The team removes the helper, leaves earlier tool results as they were sent, and lets compaction manage the length of the conversation.